A finance lead at a pet supply brand is asked to approve an AI tool for the company's retail advertising. His question is direct: can it alter live campaigns, and can it change what the company spends without anyone agreeing first?

For Adspirer Retail Media Ads, a plugin on the Claude marketplace, the first answer is yes. It has full campaign read and write access, meaning it can both view and change campaigns, and it plans, launches and optimizes them on Amazon Ads and Walmart Connect. The second answer, according to the plugin's listing, is no: it works "with your approval on every spend-affecting change." The finance lead can therefore tell his team that, by the listing's account, the user signs off whenever a change would affect spend.